Renee administers Claude for Government for a state parks department and has two requests in her queue. The reservations team keeps copying records out of the department's booking system and pasting them into chats. The grants team wants everyone to have the same set of skills and commands in Claude Desktop.

These requests call for two different features. A connector lets Claude reach another service, such as Microsoft 365 or a system of the agency's own, so it fits the reservations team. A plugin packages skills and commands for Claude Desktop, so it fits the grants team.

Renee sets up both in the Claude for Government web portal. For the booking system she selects Add connector on the Connectors card. For the grants team's package she selects Add plugins on the Plugins card and drops in the plugin's file.